Help with stalled HIPAA setup for a Claude API organization comes from different Anthropic teams. Sales handles the case where an organization admin can't see the setup card for a reason other than the company's confirmation that the organization processes no protected health information (PHI). In that case Anthropic executes the Business Associate Agreement (BAA) and enables HIPAA readiness. Support or the account team handles a disabled **Enable** button. Both cases concern the Claude Console's **HIPAA compliance** card.